**Learning a project's vocabulary and habits**

Unfamiliar terms and unknown coding habits slow down anyone new to a repository. Asking Claude Code for a glossary of the project's own terms addresses the first problem, and asking which conventions and patterns the code follows addresses the second. Question order matters too, with wide questions about the whole project coming before detailed ones about a single area. These three practices are the recommended tips for getting to know a new codebase with Claude Code.